An agent shipped in a Claude Code plugin honors only a subset of the subagent frontmatter fields. The complete set consists of `name`, `description`, `tools`, `disallowedTools`, `model`, `permissionMode`, `maxTurns`, `autoCompactWindow`, `skills`, `mcpServers`, `hooks`, `memory`, `background`, `effort`, `isolation`, `color`, `initialPrompt`, `omitClaudeMd`, and `experimental`. You write these fields as YAML frontmatter at the top of a subagent definition, which is a Markdown file matching `agents/*.md`.